Match the administrative task on Claude Platform to its tool:

| Task | Use |
| --- | --- |
| Receive events about enforcement actions on your organization's user profiles | Organization webhooks |
| Read organization or workspace rate limits, or set workspace rate limits | Rate Limits API |
| Follow developer productivity and Claude Code adoption | Claude Code Analytics API |
| Retrieve audit and activity data | Compliance API |

The last row carries a caveat: with a Console Admin API key, only part of the Compliance API is within reach.